**I've been treating `description` on `agents.create()` as a note for my teammates, things like "v2, owned by Priya". Does it matter in a Claude Managed Agents multiagent setup?**

It matters a lot, because the reader is the coordinator agent. When deciding whom to spawn from its roster (its list of delegates), the coordinator goes by each entry's `name` and `description`. An ownership note gives it nothing to choose with. Say what the agent is good at and what to hand it. With the Python SDK (beta):

```python
extractor = client.beta.agents.create(
    name="Document extractor",
    description="Extracts fields from one document into a JSON file. Give it the input path and the output path; it reports the file it wrote.",
    model="claude-sonnet-5-6",
    system="Extract the requested fields and write one JSON file per input document.",
    tools=[{"type": "agent_toolset_20260401",
            "default_config": {"enabled": True, "permission_policy": {"type": "auto"}},
            "configs": [{"name": n, "enabled": False} for n in ("web_fetch", "web_search")]}],
)
```